Tracing a tool call through Claude Managed Agents shows how the architecture fits together. The call arrives at a workspace that was provisioned from a template, and it was sent by a loop consisting of Claude and its tool calls. That loop runs on Anthropic's orchestration layer and is fed by the Agent config. The receiving workspace is the Container, and the template behind it is the Environment.